# Designing Diagnostic Math Items in k12-check-for-understanding

A Check for Understanding is a short formative check that a teacher reads for what it reveals about student thinking. The k12-check-for-understanding skill, published in Anthropic's k12-teacher-skills repository, tells Claude how to build one for a math standard, along with a teacher guide that routes each likely response to a next instructional step.

Scope comes first. A standard holds several separable ideas, called learning components, and the skill's cross-cutting checklist requires that the teacher confirm the focus before every item is scoped to it. The finished check holds 1–3 items and no more.

Construction happens in Step 4, where Claude works through the build section of the subject file. Its parts are coherence-map analysis, a prioritizing of documented errors against the confirmed component, the misconception-to-stem map, item design by rigor, and notes for the teacher. The coherence map has a further role: under the checklist, it must ground every route that distinguishes prior-grade from on-grade work.

Each item must also fit its standard and grade. The rigor label has to match the standard, and the format has to follow the rigor table. Numbers and representations stay within the grade's range and honor any constraints that the confirmed component carries.

Distractors, the wrong answer choices, carry the diagnostic signal. The checklist calls for one distractor that reflects a prerequisite gap and one that reflects an on-grade confusion. It also says that no two rows may route alike, and that every next step must name a sub-skill, a representation, or a task type.